**Claude Tag setting: `guest_policy`**

`guest_policy` determines what Claude does in a Slack channel while a Slack guest is in it. The value is an object with a `type`. Under `allow`, Claude answers in the channel. Under `restrict`, it does not answer. Under `channel_only`, it answers with only the Bundles attached to the channel itself. Null clears the policy. It is an optional field of `settings` in the Claude API's beta Set Up Slack Channel request for Claude Tag.

```json
{
  "slack": {"channel_id": "C0456EFGH", "workspace_id": "T0123ABCD"},
  "settings": {"guest_policy": {"type": "channel_only"}}
}
```